The compiler, and not a failed API call, is what catches a missing required parameter when a Rust program prepares a message for Claude. Each parameter of the request has a method of its own, and the code builds only when all the required ones are present. A request that asks a short question looks like this:

```rust
let params = MessageCreateParams::builder()
    .model(Model::ClaudeOpus5_6)
    .max_tokens(1024)
    .messages([MessageParam::user("Name three sorting algorithms.")])
    .build();
```

The mechanism is the builder returned by `MessageCreateParams::builder()` in the Anthropic Rust SDK, the beta library for the Claude API.